Lucía, a law student, typed "April 15th" and "half a year" into her skill's metadata, and the legal-builder-hub plugin did not honor either value. She wants to know the formats it expects.

The plugin, from Anthropic's claude-for-legal repository, accepts only strict shapes in `SKILL.md` frontmatter. The field `last_verified`, the date the author last confirmed the bundled references, must be an ISO 8601 date written `YYYY-MM-DD`. A date in the future is treated as `unknown`. The field `freshness_window`, the period for which that confirmation is good, must read `N days`, `N months` or `N years`, where N is a positive integer no greater than 120.

Her corrected lines are:

```yaml
last_verified: 2026-04-15
freshness_window: 6 months
```

A window of `180 days` would fail because 180 exceeds 120, whereas `6 months` fits.